How many scopes should an MCP client ask for when it authorizes against a protected MCP server? Only those that its intended operations need, and nothing beyond them. The 2026-07-28 Model Context Protocol specification states this as a SHOULD for clients implementing authorization flows over HTTP-based transports, and it identifies the rule as the principle of least privilege.